**Is the mandatory state report hooked up the same way in both Anthropic SDKs? We ship a Claude browser driver in each language.**

No, one is a method and the other is a constructor option. Both SDKs offer the beta base class `BetaAbstractBrowserToolset20260801`, and every driver must report browser state: the open tabs and what changed. A Python subclass defines a method with a leading underscore:

```python
def _browser_state(self, context: BetaToolsetCallContext) -> BetaBrowserState:
    ...
```

A TypeScript subclass hands a `browserState` function to `super()` in its constructor. Here `backend` is your own wrapper around the automation library:

```typescript
super({
  ...options,
  browserState: () => ({
    tabs: backend.tabs().map((tab) => ({
      tab_id: tab.id,
      title: tab.title,
      url: tab.url,
      active: tab.id === backend.active
    })),
    state_changes: backend.drainChanges()
  })
});
```

The two keys, `tabs` and `state_changes`, are the same in both languages.